**`retrieve`, `update` and `archive` on service accounts (Anthropic TypeScript SDK)**

`client.organization.serviceAccounts.retrieve(serviceAccountID)` reads one organization service account in the Anthropic TypeScript SDK through GET /v1/organizations/service_accounts/{service_account_id}. With `update(serviceAccountID, { ...params })`, a POST to the same path changes the account. With `archive(serviceAccountID)`, POST /v1/organizations/service_accounts/{service_account_id}/archive archives it. All three methods return a `ServiceAccount`. A `delete` method is not among the service account methods.

```
client.organization.serviceAccounts.retrieve(serviceAccountID) -> ServiceAccount
client.organization.serviceAccounts.update(serviceAccountID, { ...params }) -> ServiceAccount
client.organization.serviceAccounts.archive(serviceAccountID) -> ServiceAccount
```